Version mismatches or unexpected behavior in Claude Code can come from having several copies installed on the same computer. The remedy is to cut them down to a single installation and uninstall the rest. For the one that stays, the recommended choice is the copy placed by the native installer: `%USERPROFILE%\.local\bin\claude.exe` for Windows users, and `~/.local/bin/claude` for those on macOS or Linux.